**A web page arrives where an MCP response was expected**

Two situations can hand Claude Desktop a web page with a success status when it contacts a managed MCP server: the entry's **URL** points to a website, or the network substitutes its own block page. The page itself goes unrecorded, so rule out the address first by checking that it is the server's endpoint. With a correct address, the network team should check for a firewall or secure web gateway blocking MCP traffic to the host and allow that traffic. In `main.log`, the server's `[error]` line reports this case as `Unexpected content type: text/html`.